**Q: We want to take projects out of view in our third-party (3P) deployment of Claude Desktop for a while, but I'm nervous. Will people lose their projects if we switch the feature off?**

They won't. Claude Desktop v4.4212.0 (2026-10-29) added the 3P setting `projectsEnabled` for this. Set it to `false` and projects are hidden in both Chat and Cowork:

```json
{
  "projectsEnabled": false
}
```

The setting hides projects and does not delete them. When you turn the setting on again, the projects come back, so you can use it as a temporary measure and reverse it later.